Unit tests pass for a recycling plant's upload rules, but the developer wants proof from the real product before closing the ticket.

For file checks (beta) in Claude Enterprise's Inference hooks, which hold uploads for a verdict from the organization's AI security server, the live test starts once enforcement is on. He waits about a minute, opens a chat on claude.ai, and uploads one file that his rules deny. A plain text or code file is a poor choice, because it might get no file check. Success has two parts: the file is refused, and the server's records show the deny. If the file goes through instead, he works through **Recent errors**, his rules, **Enforce verdicts**, **Mode**, **Requests inspected (%)** and **Who is inspected**.